Kenji writes a build script that needs a code-reviewing helper inside Claude Code, and he wants the helper's definition to travel with the command itself.

The `--agents` flag defines custom subagents dynamically from JSON. Each key names a subagent, and its object holds fields such as `description` and `prompt`:

```bash
claude --agents '{"reviewer":{"description":"Reviews code","prompt":"You are a code reviewer"}}'
```

As his definitions grow, quoting a long JSON string in the shell gets awkward. When he runs Claude Code non-interactively with `--print`, the value can instead be the path to a JSON file that holds the same object:

```bash
claude --print --agents ./agents.json "query"
```

The file form works only with `--print` and requires Claude Code v2.1.281 or later. Otherwise he passes the JSON inline.